An hourly job at a local-news aggregator compares each batch of security results with the previous one and posts any differences. A colleague signed off a correctly configured setting at noon, and the job posted nothing for that control.

Silence is the expected outcome. In the Security posture results from the Claude Compliance API, a control checked automatically keeps the check's own `status` (`passed`, `matches_profile` or `exceeds_baseline`) and a `passed` rating when the check passes and a Completed or Accepted risk attestation, meaning a person's sign-off, is in effect. The `attestation` field is `null`: Completed is never shown there, and Accepted risk is hidden while the check passes on the accepted value.

A Failed attestation is the one that the job would notice. In effect, it overrides the passing check, turning both `status` and `rating` to `failed`. It is also never shown, so `attestation` stays `null`.